**Questions and answers about the Unthread plugin for Claude**

*How does the Claude marketplace describe Unthread?*
The marketplace listing calls Unthread a "support intelligence layer". By the listing's account, it becomes a native part of a user's AI workflow and helps that user stay on top of how their helpdesk, the operation that handles support requests, is performing.

*What work can be done with it from Claude?*
According to the same listing, a user working directly in Claude can analyze support metrics, keep watch on SLAs (service level agreements) and search through conversations.

*How many tools does the Unthread plugin provide?*
It provides six: get_current_user, list_conversations, get_conversation_by_id, get_time_series_analytics, list_custom_fields and get_custom_field.

*Is there a pattern in the tool names?*
Every name starts with either "list" or "get". The two "list" tools are list_conversations and list_custom_fields. The four "get" tools are get_current_user, get_conversation_by_id, get_time_series_analytics and get_custom_field.

*Which subjects have both a "list" tool and a "get" tool?*
Conversations and custom fields each have a pair. For conversations, list_conversations is matched by get_conversation_by_id. For custom fields, list_custom_fields is matched by get_custom_field. The other two tools, get_current_user and get_time_series_analytics, have no "list" counterpart among the six.

*Which tool name refers to analytics?*
Only get_time_series_analytics does. Its name fits the listing's claims about analyzing support metrics and tracking helpdesk performance.